At a solar installation firm, sales manager Olu hears two complaints about the enquiries that come from forms filled in on Facebook and Instagram: many are poor prospects, and some reach the sales team late.

Both complaints fall within `meta-lead-ads`, a skill in the Meta Ads Skills by PaidSync.ai plugin on the Claude marketplace. It reviews and builds Meta lead ads, also called instant forms. The review shows cost per lead by ad and by form. It weighs form type and questions against lead quality, which addresses the poor prospects. It also looks at how leads reach the CRM, the firm's customer relationship management system, and how fast, which addresses the delays. Because the skill builds lead ads as well as reviewing them, Olu can use it for new ones too.